**`agent.message` event (Claude Managed Agents, beta)**

`agent.message` is an agent response event in the session conversation, returned by `GET /v1/sessions/{session_id}/events`. It has an `id`, a `processed_at` timestamp for when the response was generated, and `content`. The `content` field is an array whose items are text blocks (`BetaManagedAgentsTextBlock`) or redacted blocks (`BetaManagedAgentsRedactedBlock`). A redacted block is a placeholder for content withheld by Anthropic model policy.